No separate uncached runs were needed to estimate what caching saved on coding tasks. Anthropic re-priced the token counts already recorded for Claude Sonnet 5.5 and Claude Opus 5.5 on 478 SWE-bench Pro problems, billing all input tokens at the input price and keeping output as it was. That total was then divided by the metered cost, the amount a Claude Platform customer's organization would be charged, in which the opening request of each task counts as a cache write. The quotient is the prompt caching factor.